**Q: Users of our Claude Sonnet 5.5 chatbot complain about the pause before any text shows up. What should I change first?**

Lower the effort level, which governs how much the model thinks. Higher effort means a longer wait before the reply starts, and the Claude API default for Claude Sonnet 5.5 is `high`. For chat and other latency-sensitive work, start at `medium` or `low`, then raise effort if answer quality needs it.

A tempting alternative is adding a line such as "answer quickly and think less" to the system prompt. Skip it: asking Claude Sonnet 5.5 in the system prompt to think less doesn't reliably reduce its thinking. When you want less thinking, the effort level is the control to use.